The cost spreadsheet for an online furniture store's product-description generator has two cells per model: input and output. For Claude Opus 4.8 they read $5 and $25 per million tokens (MTok). The developer now wants to estimate bulk jobs and reuse of a long brand guide, and base rates alone don't cover either.

The Claude Platform Pricing page, https://platform.claude.com/docs/en/about-claude/pricing, has the full price list for Claude models, including batch discounts and prompt caching rates. Batch API requests are 50% off. Prompt caching has separate write and read prices: on Claude Opus 4.8, a 5m cache write costs $6.25 / MTok, a 1h cache write $10 / MTok, and a cache read $0.50 / MTok.

Cache read rates differ by model. Reads cost 10% of base input on Claude Opus 4.8 but 5% on Claude Opus 5.6, so the developer should look up each model separately.